**Rule of 40 and Magic Number: what thresholds does Anthropic's unit-economics skill apply?**

Both appear in the benchmarking step of the unit-economics skill, part of the private-equity plugin in the anthropics/financial-services GitHub repository. The SaaS Rule of 40 adds the growth rate to the EBITDA margin and looks for a sum above 40%. The SaaS Magic Number divides net new ARR (annual recurring revenue) by the prior period's sales and marketing spend and looks for a result above 0.75x. The denominator is the prior period's spend. These two benchmarks each have one threshold, whereas the skill grades retention, LTV:CAC (lifetime value to customer acquisition cost) and CAC payback in three tiers.